# Sessions and Signatures in Zoom Video SDK

The partner-built Zoom plugin for Claude, kept in the `anthropics/knowledge-work-plugins` GitHub repository, includes an authorization reference for Zoom Video SDK. It explains that Video SDK authenticates the users who join a video session with JWT (JSON Web Token) signatures. These signatures have to be generated server-side. The reason is the SDK Secret, the credential used to sign the token, which has to be protected and kept out of client code.

The reference lists six claims, the named fields that the token carries:

| Claim | Meaning |
|---|---|
| `app_key` | The developer's SDK Key |
| `tpc` | The topic, which is the session name |
| `role_type` | 0 for a participant, 1 for a host |
| `user_identity` | A unique user identifier (optional) |
| `iat` | The issued-at timestamp |
| `exp` | The expiration timestamp |

Of these, `tpc` shows how Video SDK differs from Zoom Meetings. Video SDK sessions are not pre-created, and no API call is needed to set one up beforehand. A session is created automatically when the first participant joins with a given topic.

The developer may choose any string for the topic. The reference offers `"room-123"`, `"consultation-abc"` and `"game-lobby-5"` as examples. All users who join with the same `tpc` value join the same session. If three people hold tokens whose topic is `"room-123"`, the first of them to join creates that session, and the other two enter it when they join.